Getting from raw deal data to a finished M&A analysis takes seven stages in one Anthropic workflow. Inputs come first, followed by purchase price analysis and then sources and uses. The fourth stage is pro forma EPS, meaning combined earnings per share and whether the deal is accretive or dilutive. Sensitivity analysis and breakeven synergies follow, and output closes the sequence. This is the workflow of the merger-model skill, found in the investment-banking plugin of the GitHub repository anthropics/financial-services.